`k12-lesson-prep` is an agent skill in the anthropics/k12-teacher-skills repository, part of the set included with Claude for Teachers. It serves as a prep partner for a lesson that the teacher already has. The skill works through the lesson's key student task together with the teacher, and it leaves behind a short prep note that is meant for the teacher only.